Creating a memory twice at the same path in a Claude Managed Agents memory store (public beta) does not replace the first one. A seeding script that calls the Python SDK's `client.beta.memory_stores.memories.create` for `/preferences/formatting.md` when that path is taken gets a `409` instead. The response reports which memory is in the way through `conflicting_memory_id`, and the error is named `memory_path_conflict_error`.